To report on team chat history in Zoom, an integration has two APIs to call, one for chat message reports and one for chat sessions reports. Neither is listed under the general `report:read:admin` scope. Both fall under a separate classic OAuth scope, `report_chat:read:admin`, which the Zoom plugin for Claude (anthropics/knowledge-work-plugins) documents with the description "View your team chat history report".